# Worked example: from an unfamiliar project to a first commit with Claude Code

A developer has installed the Claude Code CLI, logged in, and wants to make a small change in a project she has not read. She opens a terminal in the project directory and starts interactive mode:

```bash
cd /path/to/your/project
claude
```

Her first prompt asks for orientation:

```text
what does this project do?
```

Claude analyzes the files and provides a summary. She attached nothing, because Claude Code reads project files as it needs them and context does not have to be added by hand. A narrower question follows:

```text
where is the main entry point?
```

Next comes the edit:

```text
add a hello world function to the main file
```

The prompt gives no file path. Claude Code locates the appropriate file and shows her the change. In this session it asks before making the change, so she selects **Yes** to approve it.

The session's permission mode is the setting that determines which actions Claude can take without asking first. She can switch it for the current session at any time by pressing `Shift+Tab`.

She records the work in the same conversation, since Claude Code handles Git operations through ordinary prompts:

```text
create a new branch called feature/quickstart
```

```text
what files have I changed?
```

```text
commit my changes with a descriptive message
```

To check the history afterward, she types "show me the last 5 commits". Had she known the task before launching, the form `claude "task"` would have opened interactive mode with that request as the initial prompt.